**What does the Verification Portal want from me when it says "No Claude usage found in Microsoft Foundry for this subscription"? Only our employees use Claude.**

It wants you to confirm that you use Claude in the Azure subscription that you're linking. Access was verified, so leave the Azure setup alone. Then look at the subscription:

- No Claude model is deployed there: deploy one, and link the subscription again.
- A Claude model is already deployed: contact your Anthropic account team.

These steps apply because your own customers don't use Claude through your product. If they did, you wouldn't link again, and you'd go directly to the account team.